**Who needs to check MCP Tunnels certificate rules by hand**

The detailed CA and server certificate requirements in MCP Tunnels (private beta) are aimed at organizations that issue certificates from their own PKI. The alternative is automatic generation that already complies: a 90-day RSA 4096-bit server certificate whose SAN is a wildcard, signed by an ECDSA P-256 CA that lasts 5 years. The tool behind that is the setup binary, used through its `setup init` and `setup renew-cert` subcommands.